Google Drive, Gmail and Slack complement each other as inputs to a company digest made by Claude. Drive documents, coupled with discussions in Gmail and Slack, supply both informal and formal information, which makes for complete coverage. These three are enabled in Settings > Connectors. If information that belongs in the digest is kept somewhere else, adding those places as further sources gives Claude a more complete view of the company.